**Questions and answers: similar-looking Zoom Contact Center scopes**

Several Zoom Contact Center resources have names that resemble one another. The answers below rely on the granular OAuth scopes reference in the Zoom plugin, which Anthropic's knowledge-work-plugins repository hosts under `partner-built/zoom-plugin`.

*Is a campaign contact list the same resource as the contacts on it?*
No. Lists use `outbound_campaign_contactlist` and individual contacts use `outbound_campaign_contacts`. Both have four actions: read to get or list, write to create, update to update, and delete to remove. Updating a list takes `contact_center:update:outbound_campaign_contactlist:admin`, while creating a contact takes `contact_center:write:outbound_campaign_contacts:admin`.

*Which scope controls an engagement's recording, and which one checks on it?*
Control belongs to the Call Control group and uses `contact_center:update:engagement_recording_control:admin`. Polling the recording's status belongs to Engagements and uses `contact_center:read:engagement_recording_status:admin`.

*Is the general engagement read scope the one for attachments?*
The reference lists a distinct scope. Getting an engagement's attachments uses `contact_center:read:attachment:admin`, not `contact_center:read:engagement:admin`. Recording status polling is likewise separate from that general scope.

*What are the two user-related Call Control scopes?*
One acts and one reads. Command control of a user uses `contact_center:write:user_control:admin`, and listing a user's devices uses `contact_center:read:user_device:admin`. Together with recording control, they make up the three Call Control entries.